A Claude Code user who stops Claude partway through a response often wants the original prompt back and the conversation returned to its earlier point. Version 2.1.73 (March 11, 2026) combined both actions, restoring the interrupted prompt and rewinding the conversation, into one keypress. The key that performed this after an interruption was the Up arrow.